**Q: My `PermissionRequest` hook rewrites shell commands in the Claude Agent SDK for TypeScript. The rewritten command stays in the sandbox as long as the original would have been sandboxed, right?**

Don't count on that from version 0.3.328 onward. That release changed how a shell command rewritten by a `PermissionRequest` hook is sandboxed: the rewrite's own permission check decides the sandbox. If your hook turns a command into one that is excluded from the sandbox, the rewritten command runs outside the sandbox.

Compare what your hook produces with the commands that you exclude from the sandbox, because the rewrite is what gets checked. The change covered `PermissionRequest` hooks, and `canUseTool` was unchanged in that release.